**I'm writing an integration test in Go with a fake MCP server that deliberately never replies. The test gives up at two minutes with no error seen. Is my worker broken?**

Probably not: two minutes is too short for what you're testing. A Go self-hosted worker for Claude Managed Agents (beta) whose MCP client lacks a timeout leaves a hung call to a wrapped MCP server unanswered for 325 seconds. At that point the worker's tool call limit, which serves as the backstop in Go, turns the call into an error tool result. To observe that path, let the test run longer than 325 seconds. The wait for this backstop applies only while the MCP client has no timeout of its own, so setting one on the client is the other case worth testing.